Newest first is how the developer of a Claude-based wine pairing assistant lists everything, including the prompt versions in his eval export. The original prompt therefore lands at the very end of the list.

Hillclimb eval reports for the Claude API expect that original at the front. In `state.json` (hillclimb state schema v2), the file an adapter hands to the report renderer, arrays preserve their order. The `variants` array, typed `Variant[]`, is required and lists the baseline first. A variant is one version under test, identified by a required `id` such as `"baseline"` or `"v1"`.

His exporter should write the original pairing prompt ahead of its revisions:

```json
"variants": [
  { "id": "baseline", "label": "Original prompt" },
  { "id": "v1", "target": "system_prompt" },
  { "id": "v2", "target": "system_prompt" }
]
```

Because order is kept as written, the arrangement has to be correct at the moment the file is produced.